**Output-format templates in Agent Skills**

An output-format template is a concrete example structure that an Agent Skill gives the agent when the skill needs results in a specific shape. The skill author writes out the layout itself, with headings and placeholders, instead of explaining the layout in sentences. Agent Skills best practices recommend templates because they are more reliable than a prose description of the format. The reason is that agents pattern-match well against concrete structures, so a visible skeleton is a dependable thing for the agent to follow.